Zero data retention, a business associate agreement (BAA), customer-managed encryption keys (CMEK) and an IP allowlist that belong to a customer stop applying to their requests once you move that customer from their own Claude API key to Linked billing. The reason is where the requests run: in your organization. Your rate limits and your data terms govern them instead. Weigh this cost before the move. Linked billing is part of Claude Platform OAuth, a Beta Service.